**Text editor: general caching rules only**

On the Claude API, the text editor tool adds nothing special to prompt caching. It is a standard client tool, so the general rules for tool definitions are the ones to follow. Placing the marker below on the last tool in the `tools` array caches the tool-definitions prefix from the first tool through that breakpoint:

```json
"cache_control": { "type": "ephemeral" }
```

Modifying tool definitions invalidates the entire cache, covering tools, system and messages. Bash and memory are in the same position as the text editor.